**Describing a package-free MCP server to the MCP Registry**

When a Model Context Protocol (MCP) server exists only at a publicly accessible URL, its metadata file, `server.json`, has to tell the MCP Registry (currently in preview) where that endpoint is. The file below lists a `streamable-http` endpoint and has no `packages` entry, which such a server is allowed to leave out.

```json
{
  "$schema": "https://static.modelcontextprotocol.io/schemas/2025-12-11/server.schema.json",
  "name": "io.github.my-username/weather",
  "title": "Weather",
  "description": "A remote MCP server for weather information.",
  "repository": {
    "url": "https://github.com/my-username/mcp-weather-server",
    "source": "github"
  },
  "version": "1.0.0",
  "remotes": [
    {
      "type": "streamable-http",
      "url": "https://weather.example.com/mcp"
    }
  ]
}
```

The required entry that carries the endpoint's `type` and `url` is `remotes`.